Fatima has a working curl script that calls the Claude Messages API on Amazon Bedrock, and her team is moving it to Claude Platform on AWS. She wants to know which lines to edit. Anthropic's examples for both platforms sign with AWS SigV4 using an access key, secret key and session token, so `--user "$AWS_ACCESS_KEY_ID:$AWS_SECRET_ACCESS_KEY"` and the `x-amz-security-token` header stay as they are.

The examples differ in these places:

| | Amazon Bedrock | Claude Platform on AWS |
|---|---|---|
| Host | `bedrock-mantle.$AWS_REGION.api.aws` | `aws-external-anthropic.$AWS_REGION.api.aws` |
| Signing service name | `bedrock-mantle` | `aws-external-anthropic` |
| Path | `/anthropic/v1/messages` | `/v1/messages` |
| Model ID | `anthropic.claude-opus-5-5` | `claude-opus-5-5` |
| `anthropic-workspace-id` header | not sent | sent |

Fatima changes the URL, sets `--aws-sigv4 "aws:amz:$AWS_REGION:aws-external-anthropic"`, removes the `anthropic.` prefix from the model ID, and adds `-H "anthropic-workspace-id: $ANTHROPIC_AWS_WORKSPACE_ID"`, which only the Claude Platform on AWS example includes.